**Finding a Zoom meeting, fetching its assets, and changing it**

To locate a meeting by topic within a date range, retrieve its assets and possibly change it afterwards, the partner-built Zoom plugin for Claude (`anthropics/knowledge-work-plugins`) shows three steps. Two are Zoom MCP calls:

```text
1. search_meetings
   q: "client onboarding"
   from: "2026-03-01"
   to: "2026-03-06"

2. get_meeting_assets
   meetingId: "MEETING_ID_OR_UUID"
```

Dates use the YYYY-MM-DD form, and either a meeting ID or a UUID fills `meetingId`. Only if the user then wants the meeting rescheduled or deleted does Claude route to `zoom-rest-api`, the REST API skill, and carry out the operation there. The `zoom-mcp` skill offers this as its Hybrid Pattern example.